**Troubleshooting case interview practice with Claude**

**The practice materials are not tailored to my case.**
Check that the case itself has been uploaded. The case material, such as a practice case problem PDF, is the required context for tailored practice. Claude uses the file to analyze the case, find the relevant data points and build the practice tools.

**The feedback on my complex recommendation is not as thorough as I want.**
Let Claude think longer. Adjust Claude's thinking settings first and then ask for the review; the change belongs before the request. Doing so gives deeper analysis of your logic and suggestions with more nuance.

**I cannot tell whether I am improving from one case to the next.**
Keep all of the work in one Claude Project, for example one named "Case Practice". With every case in the same place, you can compare across cases and watch your progress over time.

**I want feedback aimed at my recurring weak spots.**
With Memory in Projects, Claude can remember and track your level of understanding. That allows more targeted feedback, such as identifying the concepts or frameworks you often struggle with.

**I suspect my method has blind spots, but I only know one way to solve the case.**
Ask Claude to describe a different but equally strong approach, or to show an alternative analytical path you could have taken. Comparing it with your own solution helps reveal gaps in your methodology and gives you more analytical tools to use.